**How to manage an app's life cycle with the Zoom Marketplace API**

These steps use endpoints listed in `marketplace-apps.md`, the Marketplace reference in the Zoom plugin of Anthropic's knowledge-work-plugins repository. In each path, `{appId}` stands for the app's identifier, and the name in parentheses is the operation ID.

1. Confirm the scopes first. Zoom assigns scope names operation by operation, often at a granular level, and the reference advises checking the API Hub operation page for the exact scopes before writing the implementation.
2. See which apps exist with `GET /marketplace/apps` (`ListApps`), and create apps by sending a POST to the same path (`CreateApps`).
3. Look up a single app with `GET /marketplace/apps/{appId}` (`getAppInfo`).
4. Work with the app's manifest through the three operations under the Manifest tag. You can export a manifest from an existing app, validate a manifest, and update an app by manifest:

```
GET  /marketplace/apps/{appId}/manifest     getAppManifest
POST /marketplace/apps/manifest/validate    validatingManifest
PUT  /marketplace/apps/{appId}/manifest     updateAppByManifest
```

The validation path is the only one of the three without an `{appId}` segment.

5. Rotate the app's client secret with `POST /marketplace/apps/{appId}/rotate_client_secret` (`RotateClientSecret`).
6. Remove the app with `DELETE /marketplace/apps/{appId}` (`deleteApp`), which shares its path with the lookup in step 3 and differs from it in the HTTP method.